# Choosing a Review runs setting for a repository in Claude Code Review

In Claude Code Review, each repository has a **Review runs** setting that decides how many reviews a pull request gets, and the number of reviews is one of the two drivers of spend. A repository added from the admin page begins at **After every push**, the option that runs the most reviews, so check the value when you add one.

**Pick Once after PR creation** when a review at the main milestones is enough. A review runs when the pull request is opened, when it is reopened, or when it is marked ready for review.

**Pick After every push** when each revision should be reviewed. Every push starts a review, so cost is multiplied by the number of pushes.

**Pick Manual (@claude review)** when developers should decide. Neither opening a pull request nor pushing to it starts a review.

Two pull request comments adjust the count:

| Comment | Effect |
| :- | :- |
| `@claude review` | Runs one review and doesn't subscribe the pull request to future pushes |
| `@claude review always`, in **Once after PR creation** or **Manual** mode | Opts the pull request into push-triggered reviews, so cost accrues per push after the comment |
| `@claude review always`, in **After every push** mode | Leaves per-push cost unchanged, since pushes already trigger reviews |

Draft pull requests and pull requests from forks are skipped by automatic reviews, so pushing to them adds no reviews.